Lena maintains an agent that refactors game-engine scripts, and its system prompt has accumulated rules written for earlier models. She has switched it to Claude Fable 5.2 and does not know which rules to revisit or where to begin.

The Prompting Claude Fable 5.2 guide on Claude Platform fits this job. It gives prompt text and advice for Claude Fable 5.2 and Claude Mythos 5.2, along with the order in which to apply that advice:

```
https://platform.claude.com/docs/en/build-with-claude/prompt-engineering/prompting-claude-fable-5-2.md
```

Its topics are effort, early stopping, approvals, code ownership, progress updates, subagents, built-up caution, instructions and harnesses written for earlier models, and reports and refusals. A harness here is the surrounding code that runs the model. The material on older instructions and harnesses speaks directly to Lena's inherited prompt, and the stated order tells her the sequence for making changes.